**Q: What numbers should a Claude support agent hit for "understood the customer" and "answered what they asked"?**

Those are two separate metrics with different targets.

Query comprehension accuracy covers whether Claude interprets an inquiry correctly: the customer's intent, the critical next steps, and what a successful resolution looks like. You measure it by reviewing a sample of conversations. Aim for 95 percent or higher.

Response relevance covers how well Claude's reply addresses the specific question or issue the customer raised. Take a set of conversations and rate each response, using LLM-based grading, where a language model does the rating, to work at scale. The target here is 90 percent or above.